**If I pass `--tool` twice to `ant beta:agents create`, won't the second one just overwrite the first?**

It won't. In `ant`, the command-line tool for the Claude API, repeatable flags build arrays. Every `--tool` you add appends one more element, and `--event` works the same way. The following beta command creates an agent with two tools: the `agent_toolset_20260401` toolset and a custom tool named `search_docs`.

```bash
ant beta:agents create \
  --name "Research Agent" \
  --model '{id: claude-opus-5-6}' \
  --tool '{type: agent_toolset_20260401}' \
  --tool '{type: custom, name: search_docs, description: Search the documentation, input_schema: {type: object, properties: {query: {type: string}}}}'
```

Each flag value describes a single array element, written here in the CLI's relaxed YAML-like syntax.